A support engineer, Owen, depends on parse failures reporting a line and column, and he also has Python scripts that pass an open file to the loader. He wants to know which of these carry over to the TypeScript port.

The run1-toml Translation Rulebook in anthropics/code-migration-kit-with-claude-code answers both for toml 0.10.2. Python's `TomlDecodeError(msg, doc, pos)` is ported with the same fields and the same construction sites:

```ts
class TomlDecodeError extends Error {doc: string; pos: number; lineno: number; colno: number}
```

The error details therefore carry over, but the open-file habit does not. The ported `load()` accepts only a string path or an array of paths. File-like objects get a `TODO(port)` marker, which signals a deferred decision, and throw `TypeError`. The rulebook notes that the parity scenarios, which compare the port with the original, do not exercise them.